**Q: Heavy Cowork user here. How should I organize my requests so my Claude usage lasts longer, and where do I check it?**

Two habits help in Claude Cowork. Group related work into one task, and start a new conversation for unrelated work. For example, if you need a summary, a table and a cover note built from the same set of files, ask for all three in one task. When you move on to planning a trip, open a new conversation. Organizing work this way matters because multi-step tasks use more of your usage than quick questions. To check your current usage, go to **Settings > Usage** at claude.ai/settings/usage.